Under 30 days is the timeframe given for an automated advertising platform to achieve human-level return on ad spend (ROAS) when it manages multi-million dollar budgets. The claim was made by João Sobreira about the platform of Advolve, the company he co-founded. It appears in Anthropic's customer story about how Advolve automates digital marketing with Claude.